A print shop manager pulls the headline numbers for the month and sees two oddities: overdue bills show as a negative amount, and expenses show as zero although dozens of expense lines exist.

The month-end-prep skill in Anthropic's small-business plugin warns about both, under the blunt line "QuickBooks summary fields lie." According to the skill, the AP aging summary, which groups unpaid supplier bills by age, nets vendor credits into its buckets and can show a negative overdue figure. The P&L summary can report expenses as zero against real rows. The skill therefore tells Claude to read `../../shared/quickbooks-report-traps.md` before quoting any total from a QuickBooks summary object. The fix it prescribes is to total the rows, or to use the detail call. The manager's true expense figure comes from adding up the individual lines.